# Decision guide: test in the MCP Inspector or integrate first?

A developer building a Model Context Protocol (MCP) server with the Python MCP SDK can connect it to Claude or another application straight away, or test it on its own first. The SDK has a built-in option for the second path: the MCP Inspector, which runs in a browser and supports real-time testing and debugging with no full application attached.

**You have just changed the server code.** Use the Inspector. It is suited to a cycle of editing code, trying tools, checking how they interact and debugging, and the cycle does not need an application setup.

**You want to know how one tool handles different inputs.** The Inspector fits here too. Testing individual tools with various inputs is one of the regular steps in that cycle.

**Two tools depend on the same data.** Run them in sequence in the Inspector. A typical check modifies a document with an `edit_document` tool and then calls `read_doc_contents` on the same document ID to see whether the change took effect.

**The tools pass these checks.** Move on to integrating the server with Claude or your other application. Doing the Inspector work beforehand saves time, because issues are caught early and functionality has been verified by the time integration begins.

**What choosing the Inspector takes.** Activate the project's Python environment, then pass the server's file name to `mcp dev`:

```bash
mcp dev mcp_server.py
```

The command now starts Inspector version 2, so Node.js 22.19 or later must be installed.